**Choosing a chunking strategy**

A chunking strategy is the method used to divide documents into pieces for a RAG (Retrieval Augmented Generation) system, such as character-based, sentence-based or section-based splitting. The Claude Academy course "Claude with Amazon Bedrock" says the choice depends entirely on the specific use case and that chunking is often an iterative process. Start with a simple approach, test it with your own documents and use cases, then refine it based on the quality of the results.